When a follow-up task written to a CRM touches something sensitive, a health matter for example, the task refers to it by category and holds nothing beyond what the follow-up needs. That practice sits alongside a broader one: information about estates, beneficiaries and meeting notes is confidential, and a review includes only the portion it requires. Both instructions are given to Claude in the estate-and-tax-brief skill, which belongs to Claude for Financial Advisors, a plugin from Anthropic.